**Q: Can one Notion database hold a second set of rows with its own schema? And while I'm at it, how would I drop a column I no longer want?**

It can. A data source is the part of a Notion database that owns a schema and rows, and `POST /data_sources` adds another one to an existing database. The notion-api skill in Anthropic's claude-tag-plugins repository lists its body as `{parent:{database_id}, title?, properties}`, where the title is optional.

For changes, `PATCH /data_sources/{id}` updates the schema (through `properties`), the `title`, or the trash status of the data source. To remove a column, set that property to `null` in the patch, which deletes it.